**Where the guided demo's switches live**

Changing what the agent can do in the guided demo of Anthropic's `anthropics/agent-sdk-workshop` repository takes an edit in just one place. Tools, sub-agents and memory are each controlled by a boolean: `ENABLE_TOOLS`, `ENABLE_SUBAGENTS` and `ENABLE_MEMORY`. The learner flips them singly, with a run in between. All three sit alongside the demo's stretch goals in the Python file `config.py`, and no other file in the demo gets edited.